**We've had a CLAUDE.md in our repo for a while now. Is there any point in running /init, or is that command only for new setups?**

The `/init` command in Claude Code also works on projects that already have a CLAUDE.md, the file that supplies Claude with persistent project context. In that case, according to Anthropic's guide to CLAUDE.md files, Claude reviews the current file and suggests improvements based on what it learns from exploring your codebase. The command therefore has two uses: generating a starter file for a project without one, and getting suggested improvements to one that exists.